**Q: We have no evals at all, so the single agent loop kit is off the table until we write some, yes?**

No, you can start without one. The baseline step of the single agent loop kit (GitHub repository anthropics/single-agent-loop-kit) builds an eval with you. It does need two things that only you can give: a way to run your system on a test request outside production, and someone who can say what a correct outcome is for the common requests. If either is missing, the system cannot be scored yet, and the README says to sort that out first. Its reason: "Without a score, a migration is a matter of opinion."